**Q: I've shipped plenty of Node services. What are the hosting options for the Chat SDK × Claude Managed Agents quickstart, and what is likely to bite me on serverless?**

One option for `managed-agents/chat-sdk` (anthropics/claude-quickstarts) is a single long-lived process: `npm start` with `HOST=0.0.0.0`, set only after replacing the demo `getUser`, which trusts every caller. The other is anywhere that can host a Hono app, because the `/api` routes are one platform-neutral Hono app in `src/app.ts`. There you mount `deployedApi()` and serve the page statically. The binding constraint is duration rather than runtime: `/api/chat` stays open for the whole turn, and serverless caps are often seconds.